`bash`, `web_fetch` and `web_search` are valid `name` values in the `configs` array of `agent_toolset_20260401`, the built-in toolset of Claude Managed Agents (beta header `managed-agents-2026-04-01`). Each has its own `enabled` field, so each is switched on or off individually. The two web tools should be set to `true` only when the job as described needs the web; a general-purpose or open-ended job leaves them off.

```json
"configs": [
  { "name": "bash", "enabled": true },
  { "name": "web_fetch", "enabled": false },
  { "name": "web_search", "enabled": false }
]
```